Certain requests get refused by the Claude API because of where they start, and they work again when they are sent from outside the agent's sandbox. The starting point in question is a cloud sandbox with `limited` networking, and only some calls are rejected, not all of them. This behavior comes from the Claude API restrictions in limited sandboxes, part of Claude Managed Agents, which is in beta and takes the header `managed-agents-2026-04-01`. Many such requests still succeed until December 14, 2026, which is why developers should relocate them ahead of that day.